**Q: I have to estimate our `anthropic` Python SDK upgrade from 0.x to 1.x for sprint planning. Is it all small mechanical edits, or does some part need real rewriting?**

Budget real time for one part: the move from Text Completions to Messages. It is the only non-mechanical change in the 0.x to 1.x upgrade of the `anthropic` Python SDK. Version 1.x drops `client.completions.create()`, the method that called the `/v1/complete` endpoint, so each of those calls has to be rewritten as `client.messages.create()`.

That rewrite reshapes both ends of the call. A single prompt string becomes a list of role-tagged messages, and the reply is read from content blocks. To size the job, count the `completions.create` call sites in your codebase. A project with none can skip this change.